`visitor_management:write` and `visitor_management:write:admin` are Zoom classic OAuth scopes for Visitor Management with an identical description, "Update visitor management information", but different APIs. The Zoom plugin's classic scopes reference (anthropics/knowledge-work-plugins) associates `visitor_management:write` with Update an invitation, Delete an Invitation and Check in a visitor. It lists Send an invitation only under `visitor_management:write:admin`.